Three background retries is the most Claude Code makes when a passing network problem stops it from loading your claude.ai MCP servers at the start of a session. No action is needed if one of those attempts succeeds, since the servers then appear. When they are still missing afterward, restart Claude Code so it requests them again. This retry behavior covers the list of claude.ai connectors, the name for MCP servers added in claude.ai.